**What does "WIF" stand for in Claude Platform, and what are the alternatives to it?**

WIF is Workload Identity Federation, one of three credential options for authenticating to Claude Platform. The other two are API keys and interactive OAuth login. So the full list to choose from is:

- API keys
- interactive OAuth login
- Workload Identity Federation (WIF)

To decide among them, read the authentication overview on platform.claude.com, which explains when to use each option. For configuration details there is a separate WIF reference that documents the credential precedence order, the schema of the profile configuration file, and the layout of the configuration directory.